The response router in an apartment-listing assistant branches on `stop_reason`. After the team asks the Claude API to condense a long chat for the first time, the router falls into its "unknown value" branch and finds no reply text to show.

That is what success looks like with on-demand compaction, the beta (`compact-2026-09-04`) that summarizes already-sent messages when a request includes `"compaction": {"type": "summarize"}`. A successful response carries:

```json
"stop_reason": "compaction"
```

Its content is one signed `compaction` block and nothing else, with no answer for the renter and no tool call beside it. The router needs a branch that stores the block and displays nothing. On the next request, the block goes first in the history in place of the summarized messages, and that request also sends the beta header. Any other `stop_reason` on a compaction response means no block was written.